**Making an exception inside a blocked sandbox path in Claude Code**

*I use `denyRead` in the Claude Code sandbox to block reads on a big directory, but there's one subfolder in there that does need to be readable. Do I have to break up the deny rule into lots of small ones?*

No. Use `allowRead`, a sandbox filesystem setting that Claude Code added in version 2.1.77 on March 17, 2026. It re-allows read access within regions that `denyRead` covers. Keep the broad `denyRead` rule on the large directory, and use `allowRead` to open the subfolder back up for reading. The setting needs 2.1.77 or later, which you can confirm by running `claude --version`.